Merger and acquisition tasks such as data room diligence, board consents, disclosure schedules and the closing checklist fall to the Claude plugin that Anthropic named Corporate Legal, which a team can also set up for entity compliance, public-company governance or board work. Checking a nondisclosure agreement (NDA) or a vendor agreement against the team's playbooks is a job for another plugin in Anthropic's legal set. That one also sends escalations onward with a summary in plain language for business stakeholders, and it is called Commercial Legal.